A market-research agent produces a long report over several requests. The third response comes back unfinished with nothing to resume from, but the developer logged the second request in full, including the token it sent.

That log is enough for a retry under Resumable Messages, the Claude Platform beta enabled by the header `resumption-2026-10-08`. A resuming request is one that sends a resumption token to carry on an unfinished turn. When no usable token is left for the latest response, the developer can send an earlier resuming request again, with the token and the blocks it originally held, and throw away the responses that came after it.

Two limits apply. The retry is possible only while the earlier token is unexpired. Server tools can also run again, so the agent may repeat tool work it has already done once.